**New to this. Once the MSApps Java LSP plugin is added, what tells Claude when to reach for it? Is there some phrase I should say?**

The MSApps Java LSP plugin ships a skill called java-lsp, and that skill's description is what directs Claude. It reads: "Use this skill whenever Claude needs semantic intelligence on Java source — compile errors, type info, go-to-definition, find-references, or call-graph context." So the intended cases are questions about the meaning of Java code, such as what type something has, where it is defined, or where it is used. The description also lists trigger phrases, among them "Java LSP" and "jdtls", the short name of the Eclipse JDT Language Server that the plugin relies on.